**Q: My understanding is that the design-playground template updates its preview by writing straight to an element's inline styles. Correct?**

Yes. In the playground skill's design-playground template (Playground plugin, anthropics/claude-plugins-official), values from a `state` object are applied directly to the inline styles of a preview element. The example `renderPreview()` function looks the element up with `document.getElementById('preview')` and then assigns style properties, appending `'px'` to the radius and padding values:

```javascript
function renderPreview() {
  const el = document.getElementById('preview');
  el.style.borderRadius = state.radius + 'px';
  el.style.padding = state.padding + 'px';
  el.style.boxShadow = state.shadow
    ? `0 ${state.shadowY}px ${state.shadowBlur}px rgba(0,0,0,${state.shadowOpacity})`
    : 'none';
}
```

Here `state.radius` sets the corner rounding through `el.style.borderRadius`, and `state.padding` sets the padding through `el.style.padding`. The third assignment handles the shadow the same way.